**A second customer, the same secret store**

A firm that builds fleet-routing agents is onboarding its second courier company. It stood up a separate self-hosted Claude Managed Agents deployment, with a new database, server API key, and workers, then pointed it at the secret manager and the model gateway that the first deployment already uses. A model gateway sends the server's model calls on to a provider.

The separation has to extend to those services:

* **Secret manager:** Keep the two deployments' secrets apart there, within the secret manager limits of self-hosted Claude Managed Agents.
* **Model gateway:** Give each deployment its own value for a header such as `x-tenant-id`, set under `inference.headers`. The gateway can then tell the deployments apart.

If both deployments also use single sign-on, each needs `audiences` entries that the other doesn't list.